**`eager_input_streaming`**

`eager_input_streaming` is an optional boolean-or-null field on a custom tool in the Claude beta Messages API. Set to `true`, it streams the tool's input parameters incrementally as they are generated and infers types on the fly rather than buffering the full JSON output. Set to `false`, it disables streaming for that tool even if the fine-grained-tool-streaming beta is active. The default, `null`, uses the default behavior based on beta headers.

```json
{
  "name": "lookup_order",
  "input_schema": {"type": "object"},
  "eager_input_streaming": true
}
```